**A cleanup job can't remove one of a Bundle's domain entries**

Imagine a job that deletes outdated domain entries through the Claude Tag API, a beta offered only to Claude Enterprise organizations. One entry is refused because it is read-only, and updating it through the API would be refused too. The route for that entry is claude.ai, followed by your Anthropic account team if it isn't shown there. The job can recognize this case by the error code `domain_read_only`.